Six hundred requests per minute is the total that one parent organization can send across every `/v1/compliance/*` endpoint combined. A standalone Claude Console organization, having no parent, gets that allowance for itself. Calls to the remote session endpoints draw on an additional, second request budget, whereas calls to the local session endpoints are measured against the shared 600 alone. These are the rate limits of Anthropic's Compliance API.